"I edited the request settings as soon as I saw the call, so why did the sprinklers still turn on?" asks a developer of a greenhouse controller written in Go. Claude had asked to start watering, and her code reacted by changing `runner.Params`, hoping to block it.

In the Go SDK's beta tool runner (`BetaToolRunner`, which automates tool use loops on the Claude API), a change to `runner.Params` only affects later requests. A call that Claude has already made is untouched by the edit. The runner always executes it and appends the assistant message and the tool result.

To stop the watering, she moves the decision into the handler of the watering tool and returns an error before the valve code. Claude then receives a `tool_result` with `is_error: true`. Since handlers for one turn run concurrently, her check has to tolerate parallel calls.